# Design note: XML tags in a chain-of-thought Text to SQL prompt for Claude

**Context.** Chain-of-thought prompting has a model reason in steps before answering. In the Claude Cookbook guide "Text to SQL with Claude" (September 23, 2024; Python with the Anthropic SDK, model `claude-sonnet-5-5`), the function `generate_prompt_with_cot(schema, query)` applies it to SQL generation, and XML tags organize both the input and the output.

**Input structure.** An outer `<examples>` tag holds the demonstrations, and every demonstration sits in its own `<example>` tag with three children: a `<query>`, a `<thought_process>` of numbered steps, and an `<sql>` answer. This layout shows Claude the reasoning format to follow.

```text
<example>
<query>List all employees in the HR department.</query>
<thought_process>
1. We need to join the employees and departments tables.
2. We'll match employees.department_id with departments.id.
3. We'll filter for the HR department.
4. We only need to return the employee names.
</thought_process>
<sql>SELECT e.name FROM employees e JOIN departments d ON e.department_id = d.id WHERE d.name = 'HR';</sql>
</example>
```

**What the steps cover.** The numbered lines settle the tables involved, the join condition, the filter and the returned values. In the HR case the return value is a column, the employee name. In the guide's other example, about employees hired in 2022, it is an aggregate, the average salary.

**Output structure.** The prompt closes with "Within <thought_process> tags, explain your thought process for creating the SQL query. Then, within <sql> tags, provide your output SQL query." Explanation and statement arrive in different tags.

**Why the `<sql>` tag matters to code.** The tag lets a program cut the statement out of Claude's reply and execute it. The guide's few-shot step does so in three lines, where `generate_sql` sends the prompt to the Claude API and returns the reply text, and `run_sql` runs a query against the SQLite database:

```python
result = generate_sql(prompt)
sql = result.split("<sql>")[1].split("</sql>")[0].strip()
result = run_sql(sql)
```